A backend developer has inherited a large Java service from a colleague who left. She wants Claude to help her untangle it, which means knowing where a method is defined, which other classes call it, and whether a change she makes still compiles.

MSApps Java LSP addresses that need. It is a plugin in the Claude marketplace, made by MSApps, and its listing describes it as real-time Java code intelligence for Claude. It covers four things: compile errors, go-to-definition (jumping to where a name is declared), find references (locating where a name is used) and type info. The plugin supplies these through the Eclipse JDT Language Server, known by the short name jdtls. To get it, she uses the "Add to Claude" link on the plugin's marketplace page.